Most requests from a genealogy app to Claude Haiku 5.5 are inexpensive, but those about one very large family archive cost five times more per token. The archive is reused between calls with prompt caching, so the developer expected its size not to matter.

Claude Haiku 5.5 is priced by prompt length, and that includes its caching rates. Per million tokens:

| Prompt length | Base input | 5m write | 1h write | Cache hit | Output |
| --- | --- | --- | --- | --- | --- |
| Up to 100,000 tokens | $0.10 | $0.125 | $0.20 | $0.01 | $0.50 |
| Over 100,000 tokens | $0.50 | $0.625 | $1 | $0.05 | $2.50 |

The 5m and 1h columns are the costs of writing to the cache with a 5-minute or 1-hour lifetime. On a model priced by prompt length, cache reads and cache writes count toward the request's prompt length, so a cached archive can still push a request past 100,000 tokens. Keeping the whole prompt at or under that size gets the lower rates.